Marcus, a product manager at a logistics software firm, has been asked by his engineering director for an inventory of what goes into their product, including the AI parts. He also wants that inventory checked, rather than just produced and filed.

The documents he needs are a Software Bill of Materials, abbreviated SBOM, and an AI Bill of Materials, abbreviated AIBOM. The Snyk Security plugin in the Claude marketplace lists SBOM/AIBOM as one of its five supported scanning types and describes it this way: "Generate and test Software/AI Bills of Materials".

That description contains two actions, generating and testing, which are the two things Marcus wants. It also covers both kinds of bill, software and AI. When he passes this along to a developer, he can point to `snyk_sbom_scan` and `snyk_aibom` in the plugin's tool list.